Marco, a site coordinator at a construction firm, heard that his company's Slack now has Claude in it. He wants an answer in the project channel but isn't sure how to call Claude up, or whether he needs special rights.

What his company set up is Claude Tag, in which Claude is a member of the Slack workspace. Claude first has to be added to the channel, and that step can be done by Marco himself, by a teammate or by an admin. Typing `/invite @Claude` in the channel's message box does it. After that, Marco tags Claude in a message in the channel, and Claude replies in that message's thread. If nothing comes back, Marco should ask the person who manages Claude Tag for the channel to turn Claude on there, and then try again.